About a dozen rows is the most a reply's record table may have, with one row per record or, for a single record, one row per field. Contract names are kept so nothing is lost in translation. Besides the key and status, the table shows any of `approval`, `reading_basis`, `geometry_path`, `actuals_confidence`, `follows_recommendation`, `decided_at`, `decided_by`, `data_complete` and `fields_missing` that are present. The complete record is stored where its contract directs, or beside the run's other outputs, with the file named in the reply. Claude for Manufacturing's `shared/replies.md` prescribes this in place of raw YAML or JSON.